**Q: To see what an existing TRES Finance rollup rule produced, I can just filter on `typeId` with the rule's id, can't I?**

Not by itself. The tres-rollup-review skill in the TRES Finance plugin for Claude Code warns that `typeId` is not a rule filter. `type_id` is the rollup rule's id only when paired with `type_In: ["rollup", "rollup_fee"]`, and on other types it means something else entirely. To inspect a rule's output, send both filters and never `typeId` alone:

```graphql
type_In: ["rollup","rollup_fee"], typeId: "<rule_id>"
```

`typeId` is also not the on-chain hash. When you need the hash of a sub-transaction as evidence, it is `tx.identifier`, which you get by sub-selecting `tx { identifier }`.